**Q: I'm new to the Zoom Video SDK for Web. Do I create my own chat and video objects with `new`, or how do I get hold of them?**

You don't construct them. According to "Singleton Hierarchy: Navigation Guide", part of the video-sdk web skill in the Zoom plugin (partner-built/zoom-plugin in the anthropics/knowledge-work-plugins repository), the SDK uses a service locator pattern. That means the objects form a tree, and you navigate from the root `ZoomVideo` module down to the feature you need. The guide puts it this way: "You don't construct objects; you traverse to them." To send a chat message, for example, you obtain the client from the module and then ask the client for its chat object:

```js
const client = ZoomVideo.createClient();
client.getChatClient().send(message);
```